Back from a long field assignment, a hydrologist opens Claude Code and is asked to sign in again. He wants to know how long a login is supposed to last.

For Claude Code connected to Claude for Government, where it is in early access, a sign-in lasts until the organization's Session idle timeout or Maximum session length is reached, and never more than 30 days. It also ends when the user's account is deactivated or when an administrator signs the user out. A user with six active sign-ins who makes another loses the one closest to expiring.

When a sign-in ends, Claude Code asks the user to sign in again. He types this at the Claude Code prompt:

```text
/login
```

That starts the same **Cloud gateway** sign-in as before, finished in the browser with the agency's identity provider.